**Describing a code execution container and its loaded skills**

Two object types in Claude's beta Messages API deal with containers. For a skill that was loaded in a container, the response model is `BetaContainerSkill`. For details of the container that a request used with the code execution tool, the type is `BetaContainer`, which the reference describes as "Information about the container used in the request (for the code execution tool)".